Self-hosting a sandbox in Claude Managed Agents (beta) changes who secures which layer of the system. Anthropic keeps protecting the parts it operates, exactly as it does in every environment: session and work queue integrity, multitenant isolation, and agent-context minimization. The developer takes on everything that runs or is stored on the developer's side. That covers the sandbox image and its runtime, outbound network rules, credentials such as the environment service key, and the session data and memory copies that land in the developer's infrastructure.